A museum's script sorts the outcomes of a bulk Claude job that wrote exhibit captions. It runs on the developer's laptop, but the old server with Python 3.9 rejects it with a syntax error at the line `match result.result.type:`.

The cause is the language version. Branching on Message Batches API result types with `match/case` requires Python 3.10+. On earlier versions, an `if/elif` chain covers the same four types returned through the Anthropic Python SDK:

```python
for result in client.messages.batches.results(message_batch.id):
    kind = result.result.type
    if kind == "succeeded":
        msg = result.result.message
    elif kind == "errored":
        api_error = result.result.error.error
    elif kind == "canceled":
        print(f"[{result.custom_id}] Canceled")
    elif kind == "expired":
        print(f"[{result.custom_id}] Expired - resubmit")
```

The museum can use this chain for its batch results, or move the server to Python 3.10 or later and keep `match/case`.